`Anthropic.Bedrock`, `Anthropic.Vertex`, `Anthropic.Foundry` and `Anthropic.Aws` are the platform client namespaces of the Anthropic C# SDK for Claude. These clients ship as separate NuGet packages. Each namespace provides one of the client classes shown here:

```csharp
using Anthropic.Bedrock; // AnthropicBedrockMantleClient
using Anthropic.Vertex;  // AnthropicVertexClient
using Anthropic.Foundry; // AnthropicFoundryClient
using Anthropic.Aws;     // AnthropicAwsClient
```

The Bedrock class name includes the word "Mantle", unlike the other three.